**Q: I handle text, JSON and citation deltas from the Claude beta Messages API. I think there are three more kinds I'm missing. Is that right?**

Yes, the total is six. `BetaRawContentBlockDelta`, the type for a content block delta in the beta Messages API, is a union of `BetaTextDelta`, `BetaInputJSONDelta`, `BetaCitationsDelta`, `BetaThinkingDelta`, `BetaSignatureDelta` and `BetaCompactionContentBlockDelta`. The three you already handle are the first three in that list. The remaining ones are the thinking delta, the signature delta and the compaction content block delta. A handler that is meant to cover every member of `BetaRawContentBlockDelta` needs a branch for each of the six types.